**How do I get Claude Cowork to work with the tools our HR team already uses? And who decides what it can reach?**

You add a connector for each tool you want Claude to use. A connector is what lets Claude in Claude Cowork work directly with one of your systems, and Claude is more powerful when it can do that. If you want it to use three different tools, you add three connectors. As for who decides, you do: you control permissions and access. In an offer workflow, connecting your tools is part of setup, alongside giving Claude a working folder that holds your offer files.